**Q: Does Claude listen the whole time in voice mode? I'd like control over when it hears me.**

That depends on the listening mode you select for voice mode, Claude's spoken conversation feature. There are two. With hands-free, Claude listens the entire time, so you can speak whenever a thought arrives. With push-to-talk, Claude hears you only while you hold the button, and letting go sends what you said. Push-to-talk is offered in the iOS and Android apps, so it's the option to choose on your phone if you want to decide exactly when you're heard. Separately, you can mute the mic during a voice conversation whenever you don't want Claude listening.